# Decision guide: which call audits service account membership?

The Claude API can look at service account membership from either side. The choice depends mainly on whether the workspace is archived.

**The workspace is not archived, and you want its members.** Use List Service Account Workspace Members, a beta organization endpoint: `GET /v1/organizations/workspaces/{workspace_id}/service_accounts`. It starts from a workspace ID and returns the service accounts that belong to that workspace, along with the `workspace_role` of each.

**The workspace is archived.** The same call answers with a 400 error and lists nothing. Use `GET /service_accounts/{id}/workspaces` instead, which is the route for auditing memberships of an archived workspace. That path starts from a service account's ID rather than a workspace's, so you need to know which accounts to check.

**You hold only an Admin API key.** Get a different credential before calling List Service Account Workspace Members. It accepts only an OAuth access token with the `org:admin` scope, which comes from `ant auth login --scope org:admin` or from a workload identity federation rule.

As an example, an administrator reviewing three workspaces, one of them archived, would call `GET /v1/organizations/workspaces/{workspace_id}/service_accounts` for the two that are not archived. For the archived one, the administrator would call `GET /service_accounts/{id}/workspaces` for each service account of interest.